**Ultrareview compared with a local `/code-review`**

Ultrareview (`/code-review ultra`), Claude Code's research preview cloud review, differs from a local `/code-review` in three ways:

* **Higher signal**: each reported finding is independently reproduced and verified, so the results concentrate on real bugs rather than style suggestions.
* **Broader coverage**: a larger fleet of reviewer agents explores the change in parallel and surfaces issues that a local review can miss.
* **No local resource use**: the whole review happens in a cloud sandbox, which leaves your terminal free for other work while it runs.